CLI sign-in is the authentication method behind some cURL samples in the Claude Platform documentation. You can recognize these samples by the first header below. Switching one of them to a Developer API key means setting the `ANTHROPIC_API_KEY` environment variable to the key and replacing that header with the second one. If the key is scoped to the organization, a Claude API sample must name a workspace in `anthropic-workspace-id` as well.

```
Authorization: Bearer $(ant auth print-credentials --access-token)
```

```
Authorization: Bearer $ANTHROPIC_API_KEY
```